**Can tool output be used to push an agent past its cap?**

It can't. In Claude Managed Agents (beta), a session at its spending limit still lets the client hand back output for tool calls that were pending, so the application doesn't have to hold that output. Delivery only records the output: no model request follows and the pause stays in place until the budget is changed or removed. The events that carry this output are `user.tool_result` and `user.custom_tool_result`.